**Briefing: Lokalise's Customers and Its Stated Plans for Claude**

**Company.** Lokalise is a European-founded localization platform that helps global software teams deliver content in multiple languages. Its AI translation engine uses Claude through the Claude Platform, and Claude 3.5 Sonnet is the version that it integrated.

**Customers.** Developers and product managers were the audience that Lokalise served first. The platform evolved to support enterprises across three named sectors, which are technology, financial services and healthcare. Startups entering new markets are also among its customers.

**What customers rely on.** In the Lokalise case study on claude.com, CMO Etgar Bonar said that AI translations let customers enter new markets faster. His explanation was trust: customers expect human-like quality for at least 80% of their translations, on the condition that proper context is provided to Lokalise's AI engine.

**Planned work.** The case study named two next steps, both described as plans and not as delivered features.

- *Tailoring.* Lokalise intended to use retrieval augmented generation (RAG) to fit translations to each customer's style and context, with the goal of improving the personalization and accuracy of its AI translations.
- *Quality evaluation.* Lokalise planned to use Claude to assess translation quality through the Multidimensional Quality Metrics (MQM) framework. The purpose was to help customers decide which translations need review and which are ready for immediate publication.

The second plan would give Claude an evaluating role at Lokalise alongside its existing role of producing translations.